**Q: I always read the list of hooks and rules in Claude Code's folder trust dialog before accepting. Now the list is gone. Does that mean this repo has none?**

No, a short dialog tells you nothing about what the repository contains. Claude Code 2.1.353 (December 18, 2026) changed the folder trust dialog that appears at launch. It now shows just three things: the folder or repository being trusted, one warning, and a link to the docs. These replaced the earlier lists of the folder's rules, hooks and settings files.

A project can therefore have hooks, rules and settings files that the launch dialog doesn't name. If you want to review them before trusting the folder, open those files yourself.